Worried about missing rows, a developer at a parcel-locker company has started writing her own paging loop to load all staff course records into a mentoring app. She assumes that asking for 1000 items returns at most 1000.

The Anthropic Python SDK makes that loop unnecessary for Claude Academy enrollments, the one-member, one-course records that the Admin API lists for Claude Enterprise organizations without HIPAA readiness enabled. A first read looks like this:

```python
import anthropic

client = anthropic.Anthropic()

enrollments = client.organization.academy.enrollments.list(
    order_by="updated_at", order="asc", limit=1000
)

for enrollment in enrollments:
    if enrollment.actor.type == "user_actor":
        print(enrollment.actor.user_id, enrollment.course_id)
```

Here the client takes the Enterprise Admin API key with the `read:academy` scope from the `ANTHROPIC_API_KEY` environment variable. As the `for` loop advances, the SDK fetches more pages by itself. The value `limit=1000` is the size of each page and places no cap on the total.